Stepping through a debugger late in a sprint, a developer on a wedding-planning app wants to read the library code that sends her vendor-email drafts to Claude. A web search turns up more than one C# project with a similar name, and she isn't sure which matches her dependency.

The official Anthropic C# SDK has its repository on GitHub at `anthropics/anthropic-sdk-csharp` (https://github.com/anthropics/anthropic-sdk-csharp). It is distributed on NuGet as `Anthropic` (https://www.nuget.org/packages/Anthropic), requires .NET Standard 2.0 or later, and installs with one command:

```bash
dotnet add package Anthropic
```

Her installed version tells her whether that repository is the right one. As of version 10+, the `Anthropic` package is the official SDK. Versions 3.X and below were used for the community-built tryAGI SDK, which has moved to the `tryAGI.Anthropic` package. A project that needs to keep the former client should update its package reference to that name.